**My MCP server downloads documents from a web API and hands them to the client. Since they come over HTTPS, the resource URIs should just be https:// URLs, right?**

Not necessarily. What decides the scheme is whether the client can fetch the content itself, not how your server obtains it. In the Model Context Protocol (MCP) specification version 2026-07-28, `https://` is meant for resources that the client can load directly from the web on its own, without reading them through the server.

If the client depends on your server to read those documents, your server SHOULD prefer a different URI scheme or define a custom one. That recommendation applies even though the server is pulling the contents over the internet behind the scenes. Any custom scheme you create has to comply with RFC 3986, the URI standard.